**Can a hash check justify a wide permission?**

It cannot. Someone running `/claude-api hillclimb` on a Claude-powered app might reason that broad command approval is safe because the eval runner hashes its harness files and stops when they differ. That check, the harness-integrity gate, notices edits but offers no defense against an agent that already has the user's write access everywhere. Real restriction comes from how narrowly the approval is scoped, which should be one command: the eval runner. The approval is the session allowlist entry, the only security boundary the loop has.